The plan for a novel-translation workbench was to turn on automatic summarizing only when a book's conversation got long, and to lower the cutoff later if needed. The conversations are message threads, the append-only kind stored by the API.

Threshold compaction (beta) on a thread has to be there from the start. The create request and every request after it carry the edit and two beta headers, `message-threads-2026-08-12` and `compact-2026-01-12`. These are fixed fields, so they must not change, and that includes `trigger`.

```json
{
  "type": "compact_20260112",
  "trigger": { "type": "input_tokens", "value": 100000 },
  "pause_after_compaction": true
}
```

Choose the value before creating the thread. `pause_after_compaction` must be `true`, with no `instructions`. Until the trigger is reached, the thread behaves normally. This is offered on the Claude API, Claude Platform on AWS, and Claude in Microsoft Foundry.